Refunds and settlements in a Paytm merchant account are each covered by a pair of tools that Claude can use. On the refund side, the names are `fetch_refunds` and `fetch_refund_status`. For settlements, they are `fetch_settlements_by_date` and `fetch_settlement_orders`. These four tools are supplied by the Claude marketplace listing called Paytm Payment Gateway, out of 12 in total.